Suppose a PHP application has been issued a Bedrock bearer token and has no access key ID or secret access key. It can still message Claude on the `bedrock-runtime` endpoint, because Anthropic's PHP SDK builds a client from a token and a region with `Bedrock\Client::withApiKey`:

```php
<?php

use Anthropic\Bedrock;

$client = Bedrock\Client::withApiKey('your-bearer-token', 'us-west-2');

$message = $client->messages->create(
    maxTokens: 1024,
    messages: [
        ['role' => 'user', 'content' => 'Suggest a name for a bakery.']
    ],
    model: 'us.anthropic.claude-opus-4-6-v1',
);
echo $message->content[0]->text;
```

This model is numbered 4.6, so it does not support API version `2026-10-21` on Bedrock, which the latest SDK sends by default. Pin the earlier major version to avoid a possible 400 error.